After a database restore, a weather-analytics team finds two problems in its self-hosted Claude Managed Agents deployment. A credential they had shut off is accepted again, and one they recently gave their own workers no longer exists.

Both are environment keys, which workers authenticate with, and a restore returns them to their backup-time state. The `cma-server-admin` tool fixes each case. To revoke the revived key, pass its ID as `-key-id`:

```bash
echo "$ANTHROPIC_API_KEY" | ./cma-server-admin revoke-key \
  -base-url http://127.0.0.1:8400 -env env_01595EKxaaTTGwwY3kyXdtbs \
  -key-id etok_01AbCdEfGhIjKlMnOpQrStUv -key-file -
```

To create a new key for the workers that lost theirs:

```bash
echo "$ANTHROPIC_API_KEY" | ./cma-server-admin mint-key \
  -base-url http://127.0.0.1:8400 -env env_01595EKxaaTTGwwY3kyXdtbs -key-file -
```

The team substitutes its own environment ID after `-env` and its own key ID. Both commands receive the API key through the pipe, and they run in the terminal where the client is pointed at the restored server.